**`items.sources.enabled` and `items.sources.environment_id`**

`items.sources.enabled` and `items.sources.environment_id` are two members of the `sources` block in the Anthropic Terraform provider's `anthropic_beta_claude_tag_slack_channels` data source. The first reports the settings level that `enabled` (whether Claude is on) comes from, and the second does so for `environment_id` (the environment or self-hosted runner pool for Claude's sessions). Both have the same six read-only attributes, one per level: `default`, `slack_channel`, `slack_default`, `slack_grid_channel`, `slack_parent_channel` and `slack_workspace`.

```hcl
output "enabled_source" {
  value = data.anthropic_beta_claude_tag_slack_channels.example.items[0].sources.enabled
}
```